**How a Managed Agents client answers tool calls in Python**

A Claude Managed Agents session sometimes waits on the client: a call needs approval, or a custom tool (one that your own code executes) needs its result. Anthropic's Python reference loop for custom tools answers both through an async client. It requires Python 3.11 or later and `anthropic` 2.19.0 or later, the first version with permission policies on custom tools.

```python
from anthropic import APIError, AsyncAnthropic

sessions = AsyncAnthropic(max_retries=10).beta.sessions
```

Four methods carry the whole loop: `sessions.events.send(session.id, events=[event])` posts answers, `sessions.events.stream(session.id)` delivers live events, `sessions.events.list(session.id)` returns history, and `sessions.retrieve(session.id)` reports session status.

An approval is a `user.tool_confirmation` event. Its `tool_use_id` is the ID of the tool-use event, and `result` is `"allow"` or `"deny"`:

```python
{"type": "user.tool_confirmation", "tool_use_id": call.id, "result": "allow"}
```

Tool output travels in a different event with a different ID field, `custom_tool_use_id`. Below, `call_tool` is your async tool dispatcher and `send` is a wrapper around `sessions.events.send`.

```python
async def run(call) -> None:
    is_error = False
    try:
        text = await call_tool(call.name, call.input)
    except Exception as error:
        text, is_error = f"Tool failed: {error}", True
    await send(
        {
            "type": "user.custom_tool_result",
            "custom_tool_use_id": call.id,
            "content": [{"type": "text", "text": text or "(no output)"}],
            "is_error": is_error,
        }
    )
```

An exception in the tool becomes text with `is_error` true, so the call is still answered. Empty output is replaced by "(no output)".

The `send` wrapper sorts `APIError` failures by status. It re-raises 401 and 403. It retries 408, 409, 429 and 5xx every 10 seconds until the send succeeds, and it counts an error with no status code as 500. Any other status below 500 is logged and the event dropped, since repeating the request can't change that answer; an archived session is one such case.